Moving an agent from Claude Fable 5 to Claude Fable 5.1 gives a developer eight prompting topics to review. Writing density and formatting concern the text the model produces. The others are effort levels, search triggering at low effort, finishing long tasks, user-facing progress updates, tool-call batching in agent loops, and passing thinking blocks back unchanged. These differences also apply to Claude Mythos 5.1, and Anthropic describes them in the guide "Prompting Claude Fable 5.1."